Before the holidays, Farah, who keeps the books for a spice shop on Wix, is asked to choose between a percentage coupon, free shipping above a set order size, a gift bundle, or leaving prices alone. She needs to know how much conversion each option requires before it pays for itself.

That calculation is the job of `wix-stores-discount-profit-calculator`, a skill in the WiX Stores Sales & CRO - Automations.app plugin from the Claude marketplace. It calculates break-even conversion and contribution profit for Wix Stores offers: percentage coupons, free shipping thresholds, bundles or no offer. All four of Farah's options are on that list, including running no offer at all. The skill also compares expected orders and checks discount stacking, which matters if the shop considers running the coupon and free shipping together.